# Two Ways the Ramp Listing Divides Up

The Ramp listing in the Claude marketplace can be read along two lines of comparison: who can do what, and how its tools are named.

**Users compared with admins**

According to the listing, a user connects a Ramp account in order to analyze spend and handle receipts, expenses, bills and more. Admins are described as having further abilities on top of that, namely managing approvals, cards and accounting across the company.

| Role | What the Ramp listing describes |
|---|---|
| A user with a connected Ramp account | Analyze spend; handle receipts, expenses, bills and more |
| Admin | Can also manage approvals, cards and accounting across the company |

**Tools with the `load_` prefix compared with the rest**

Of the 17 tools that the Ramp listing names, twelve share the prefix `load_`. Three of those twelve carry the word "spend": `load_spend_export`, `load_spend_exports` and `load_spend_programs`. The other nine are `load_purchase_orders`, `load_cards`, `load_limits`, `load_entities`, `load_departments`, `load_users`, `load_memos`, `load_locations` and `load_vendors`.

Five tools fall outside that pattern. Two start with `get_`, which are `get_ramp_categories` and `get_current_user`. Each of the remaining three starts with a verb of its own: `execute_query`, `clear_table` and `submit_feedback`.